**The /skill-doctor command in Claude Code**

`/skill-doctor` is a command in Claude Code that reports on the skills currently loaded. Its output covers two things: which of the loaded skills go unused, and how much context each skill costs. With that list, a user can prune the skills they don't need. The command is run by typing it in Claude Code:

```
/skill-doctor
```